The Kubernetes API server plays the role of OIDC issuer when a self-managed cluster uses Claude API Workload Identity Federation (WIF). Its issuer URL appears in the cluster's discovery document, and one command extracts it:

```bash
kubectl get --raw /.well-known/openid-configuration | jq -r .issuer
```

One exception applies. A cluster that runs SPIRE has the SPIRE OIDC Discovery Provider as its issuer in place of the API server, and such a cluster follows the WIF with SPIFFE setup.